**We're moving from a local browser to a cloud one for our TypeScript Claude agent. `BetaNodeFilePolicy` is already configured, so can uploads and downloads stay as they are?**

No. `BetaNodeFilePolicy` (`BetaLocalFilePolicy` in Python), the file policy shipped with the beta browser toolset, checks paths on the filesystem of the process that runs the SDK. Your cloud browser reads and writes its own filesystem, so those checks don't protect it. The SDK can't detect that a browser is remote, which puts the change on you:

- **Uploads:** Keep `file_upload` off unless your driver checks upload paths where the browser runs, using a `BetaFilePolicy` of its own.
- **Downloads:** Have the browser refuse them, unless the browser's own host has the confined download setup.